**Timeline: Claude Fable 5 rebuilds the Base44 system prompt**

Anthropic's July 2026 customer story described how Base44, a platform for building apps without technical skill, handed the rebuild of its system prompt to Claude Fable 5.

**Beforehand.** The system prompt was a bottleneck. It has hundreds of permutations, varying by first versus fifth app, free user versus subscriber, and the app's category and features. Like changes to native mobile infrastructure, which required engineers with mobile expertise, it was core work involving interdependent parts. Such work waited until Base44's top three engineers or a specialist were free.

**About the first hour.** The team and Claude Fable 5 went back and forth with questions.

**The next four hours.** Claude Fable 5 ran on its own.

**During the work.** The model flagged a gap in Base44's evals, the tests the team uses to assess models. Nobody was testing for cache hits, although a prompt change can break the cache, and at the scale of millions of users that drives up cost. Claude Fable 5 raised this blind spot and corrected it.

**At the end of the run.** It returned 90% to 95% of what the team needed.

**That afternoon.** Base44 measured the changes with its A/B testing infrastructure and shipped them.

Yoav Orlev, Base44's Head of Product, likened working with Claude Fable 5 to working with a senior engineer, who needs a briefing only on the goal and the why. A junior engineer, by contrast, needs every step specified and constant checking. He called Claude Fable 5 the first model his team tested that could reason as if it had an understanding of how software is built.